**`computer-use-2024-10-22` and version 0.30.0 of the Anthropic TypeScript SDK**

`computer-use-2024-10-22` is the name of the computer use beta that version 0.30.0 of the Anthropic TypeScript SDK (anthropic-sdk-typescript) added on 2024-10-22, along with a new model. The same release extended the SDK's support for two third-party platforms, Bedrock and Vertex, by giving each of them this method:

```ts
beta.messages.create()
```